Up to 1,000 contacts can be in one Common Room run, so Claude is instructed to page through the log, following `nextCursor` until `hasMore` is false. Because outcomes come in after the run has started, a check may find most of them pending, in which case Claude should tell the seller and offer another check. The log is read by passing the run's runId to `commonroom_list_action_logs`, a step set out in the contact-actions skill of the partner-built Common Room plugin in Anthropic's knowledge-work-plugins repository.